When a vendor sends over a SaaS agreement containing AI provisions, counsel may want those provisions checked against the team's positions on training-on-data, liability and model changes. In the anthropics/claude-for-legal repository, the ai-governance-legal plugin handles this review of vendor AI terms through one command, whose output a lawyer then reviews and verifies:

```
/ai-governance-legal:vendor-ai-review
```